A public library's reading-recommendation chat runs on Claude Sonnet 5.5 with a thinking setting that isn't adaptive. It summarizes old messages with Claude API compaction (beta), resends the newest turns with their reasoning, and wants any stale reasoning discarded automatically.

The usual control is `prefix_mismatch_behavior` inside `thinking.block_binding`. On Claude Sonnet 5.5 and Claude Haiku 5.5, however, `block_binding` works only with `thinking: {"type": "adaptive"}`. The library has three routes:

1. Switch to adaptive thinking, then set the control, sending the `thinking-binding-controls-2026-08-01` beta header with `compact-2026-09-04`.
2. Keep the current setting and meet every condition: each compaction runs on a model with preserved thinking, kept turns directly follow the summarized messages and go back unchanged, and `system` and `tools` stay the same.
3. Keep the current setting and remove the `thinking` and `redacted_thinking` blocks from the kept turns.